How does an agent that plans school bus timetables get to see the list of stops? The district's PHP app already holds an ID from `$client->files->upload`, yet the sessions it starts make no reference to that file.

Claude Managed Agents mounts an uploaded file when it is listed under `resources` at session creation. In PHP SDK 1.0.0+, describe it with `BetaManagedAgentsFileResourceParams::with()`; earlier versions require a `type:` argument on most `::with()` calls.

```php
use Anthropic\Beta\Sessions\BetaManagedAgentsFileResourceParams;

$session = $client->beta->sessions->create(
    agent: $agent->id,
    environmentID: $environment->id,
    asyncTools: ['type' => 'enabled'],
    resources: [
        BetaManagedAgentsFileResourceParams::with(
            fileID: $file->id,
            mountPath: '/data.csv',
        ),
    ],
);
```

`fileID` names the upload, and `mountPath` sets where it is mounted, `/data.csv` in this case. The agent must already exist: create it once, store its ID, and pass that ID to each `sessions->create` call together with the environment's ID.